**Why a Claude Code session begins in plan mode**

Claude Academy's AI-native SDLC playbook describes how to run the software development life cycle (SDLC) with Claude. It recommends plan mode as the default way to open a Claude Code session. In plan mode, Claude can read the codebase but cannot edit any file until the engineer accepts the plan.

The recommendation answers a weakness in the traditional workflow. There, an engineer reads the design and starts writing code. The decisions about how to make the change, down to which files and which tests, stay in that engineer's head or at best in a ticket comment, where nobody else can review them. A reviewer's first look comes with the finished diff, and by then rework is slow.

Plan mode moves the review earlier. The engineer gives Claude the approved `spec.md` from the Design stage (Stage 2), lets Claude interview them, and keeps revising the plan until they are happy with it. Mistakes are corrected in a written plan before code is written. Because editing stays blocked until acceptance, the mode itself enforces that design review precedes code generation, at the point where changing course only means editing a document.

The setup is small. The infrastructure requirement is Claude Code with access to the repository. The prerequisite is the intent artifact, meaning `intent.md` or `spec.md`, if one exists. A `CLAUDE.md` file helps as well.